**Q: Okay, so I'm pretty new to all this. Where is it actually decided why someone at Anthropic may look at our Claude API content? Is that configured in Access Transparency?**

It is not configured there. Two things govern the purposes for which Anthropic personnel may access your content: your organization's agreement with Anthropic, and the Usage Policies at https://www.anthropic.com/legal/aup. Read those to learn when access is permitted.

Access Transparency is the separate feature that writes an `anthropic_access` event to your Compliance API Activity Feed when a person at Anthropic views covered content. It only records. The permitted purposes stay the same whether your organization has Access Transparency enabled or not.